**`rolling_conversation_cache`, `thinking_mode` and `thinking_effort`**

`rolling_conversation_cache`, `thinking_mode` and `thinking_effort` shape every model call made by `shopping_agent_runtime`, the Messages API turn loop for the shopping agent in anthropics/commerce-agents. Under `rolling_conversation_cache`, each call carries a cache breakpoint on the newest persisted message. The breakpoint is placed on the outgoing request only. Each call also sends thinking, in the mode given by `thinking_mode` and at the effort given by `thinking_effort`.